Must-do, should-do, already compliant and accepted gaps are the four categories into which a legal team's position on a new AI regulation gets sorted. Together they make up a remediation plan, which is kept for the file as a markdown document carrying a date. This is the output defined for reg-gap-analysis, the skill in Anthropic's ai-governance-legal plugin (GitHub repository anthropics/claude-for-legal) that compares a new rule with current AI governance.